A nightly report can be missing even though its scheduled deployment on self-hosted Claude Managed Agents shows a successful run. That is possible because the server marks a run as a success once the session starts, and a model call that fails later doesn't change the outcome. The place to confirm that the agent completed the work is the session history.